**Why a one-page quote shows two page numbers**

A developer sends Claude a PDF with citations enabled and sees an ending page of 4 for a quote that lies entirely on page 3. This is expected in the Claude API: the ending value points one page beyond the last page that the quote occupies. PDF pages are numbered from 1, unlike character positions in plain-text citations, which start at 0. The fields that hold a PDF citation's location are `start_page_number` and `end_page_number`.